Ten tools in one Claude marketplace listing share the opening `cs-get-`. Two have article names, `cs-get-article-headlines` and `cs-get-articles-content`, and two end in "views", `cs-get-credit-views` and `cs-get-cs-views`. The other six are `cs-get-business-profile`, `cs-get-companies`, `cs-get-core-scores`, `cs-get-deals-and-tranches`, `cs-get-event-risk` and `cs-get-key-metrics`. Together they form the full set of `cs-` tools in the Fitch Solutions plugin for Claude.